**Q: Can I bring the MCP Transports Working Group an industry-specific extension, a feature my product needs, or a gripe about an SDK's API design?**

Generally not, because all three fall in the out-of-scope list for the Model Context Protocol (MCP) Transports Working Group. Domain-specific extensions are excluded, as are product or business concerns tied to a particular implementation. SDK APIs and implementation details are excluded as well when they are unrelated to transports. That qualifier matters for your third item: official SDKs implement transport changes, and the Transports group coordinates with the SDK WG on those. An SDK complaint with no transport angle, though, lies outside what this group works on.